Locating, retrieving, uploading and re-downloading disc-stored sessions for every single interaction was one burden of running a self-built agent, as Zain Lakhani recalled it. Similar manual effort went into the shared memory layer, because all of the infrastructure surrounding the agent fell to the company itself. Lakhani, Chief AI Officer at Pendo, said roughly three months of such homegrown attempts did not work for Pendo. This was the situation before the company moved to Claude Managed Agents.